**If an old session changes, does risk detection look at it again?**

*Hi all, still learning my way around self-hosted Claude Managed Agents. Our first risk detection check finished last week. One session it covered has changed since then. Is that session considered done forever, or does it come up again? And how often does this thing run, anyway?*

It comes up again. After the first check, which covers sessions from the last 28 days, risk detection runs a check daily. The daily check reviews two kinds of sessions: those that are new since the last check and those that have changed since the last check. Your session belongs to the second group. Reviewing it means another call to Claude Haiku 5.5, billed by your server's inference provider.